The Analytics API for Claude Enterprise brings the account's analytics into an organization's own tools as data. It provides activity for each member by day. In beta, it also provides usage and cost by day, product, model, or group. Access starts with the Primary Owner, the only role that can turn the API on and create the key.